A bakery's production assistant gets a question, then hears nothing until the next batch leaves the oven about 45 minutes later. The developer built a timer that pings the Claude API throughout the wait so that the long recipe prompt stays stored.

For gaps that long, the 1-hour prompt cache is the better fit. Anthropic compared it with the 5-minute cache and with keep-alive requests, which send `max_tokens: 0` on the unchanged prefix every 4 minutes. Cost per 5-issue triage session with 45-minute pauses:

| Model | 5-minute | 1-hour | Keep-alive |
| --- | --- | --- | --- |
| Claude Fable 5.1 | $1.68 | $0.59 | $0.71 |
| Claude Fable 5.2 | $1.43 | $0.53 | $0.65 |

On both models the 1-hour duration was cheapest, despite its higher write price. On either one, the developer can drop the timer and choose the 1-hour cache.